**Q: I've got the Claude for Word manifest XML saved. Where does it go, and can I try it on just my account first?**

Yes, assigning it only to yourself for admin testing is one of the choices. The custom manifest route is meant for IT administrators deploying Claude for Word when the Office Store is disabled:

1. Sign in at https://admin.microsoft.com and open Settings, Integrated apps.
2. Select "Upload custom apps", choose "Office Add-in", and then pick "I have a manifest file on this device".
3. Upload the manifest, which comes from https://pivot.claude.ai/manifest-word.xml.
4. Assign the entire organization, specific users, specific groups, or just yourself.
5. Review the settings and select "Deploy".

The add-in can take up to 72 hours to appear for assigned users, who may need to restart the Office app.